The office manager of a small professional firm handles all sorts of documents in a week: contracts, invoices, a scanned letter, an encrypted statement. She wonders whether one plugin suits such a mix, and whether it is meant for people like her colleagues.

According to its Claude marketplace listing, PDF Tools works with forms, contracts, research papers, technical manuals, invoices, financial statements, scanned documents, municipal packets and encrypted PDFs. One caveat affects the scanned letter: the local runtime does not currently bundle OCR (text recognition).

The listing says PDF Tools is best for people who need more than a viewer. It names operators processing forms, lawyers organizing contracts, accountants handling tax documents and researchers reviewing papers, along with anyone who wants local PDF file operations with their chosen MCP host, such as Claude Desktop.